**Making every prompt variant start cold**

Comparing what two prompt variants cost on the Claude API is fair only when both start cold and the prompt under test is the single difference. One way to get there in Python is to put a fresh timestamp from `time.time_ns()` at the very front of the system prompt on each call. The Claude Cookbook guide "Cost Optimization on the Claude API" (August 2026) calls this a per-call nonce. With `MEMO_SYSTEM` as the system text that all variants share:

```python
system = f"(output demo {time.time_ns()})\n\n" + MEMO_SYSTEM
```